Cleaning up after a stopped agent has an order. A Claude Managed Agents (beta) session on Claude Models on Google Cloud (Anthropic managed) cannot be archived for its history, or permanently deleted, while it is still `running`. Sending `user.interrupt` usually changes that, but open workflow runs outlast an interrupt and can hold the session in `running`. In that case, ask the agent through a `user.message` to stop those runs. Then wait before you archive or delete. The status you are waiting for is `idle`.